Inside a shared CI runner, a genealogy site's record-transcription check cannot unset the `ANTHROPIC_API_KEY` and `ANTHROPIC_BASE_URL` that other jobs depend on. The developer still wants this one `ant` CLI step to use its own saved configuration.

A profile, the named configuration file that `ant` and the Anthropic SDK both read, can be selected two ways, with different results. `ANTHROPIC_PROFILE` ranks third in the SDK's credential order, below `ANTHROPIC_API_KEY` and `ANTHROPIC_AUTH_TOKEN`, so the runner's key would win over it.

The `ant` CLI's `--profile` flag does not follow that order. With the latest version of `ant`, API requests that use a profile passed with `--profile` ignore `ANTHROPIC_API_KEY`, `ANTHROPIC_AUTH_TOKEN` and `ANTHROPIC_BASE_URL`. The developer updates the runner to the latest `ant` and passes the profile's name with `--profile` on this step, leaving the shared variables in place.